Wen is an engineer at an architecture firm with two integration requests on his desk. One designer wants Claude to work with a drafting tool installed on her workstation. The operations team wants Claude to reach the firm's cloud scheduling application. Wen's first question is where the code for each integration should run.

With the Model Context Protocol (MCP), the open standard behind Claude's connectors, a server runs in one of two places, and that location determines which integrations it suits. A local MCP server runs on the user's device and suits desktop integrations and local tools. A remote MCP server is hosted on the internet and suits web services and cloud applications. Wen matches each request accordingly: a local server for the drafting tool, and a remote server for the scheduling application.